A team that reaches Claude through Microsoft Foundry can have older conversation context summarized automatically once input tokens hit a threshold. So can teams on Claude Models on Google Cloud, whether Anthropic managed or Google managed, and teams on Claude Platform on AWS or Amazon Bedrock, bedrock-runtime included. The Claude API offers it as well. In each of these places the capability is in beta, and its name is threshold compaction.